Subscribers on Pro, Max, Ultra, and Team plans in more than 150 countries could begin using Anthropic's proactive work agent without joining a waitlist as of December 10, 2026. Access covered iOS, Android, Mac, and the web, but it did not yet reach the EEA, the UK, or Switzerland, where Anthropic said support was in the works. For Enterprise plans the route was a private beta, requested through the account team or the contact sales form. The agent that came out of research preview on that date is Claude Duet.